An evidence copy is a single copy of a compromised MCP tunnel's stored credentials, made in Claude Enterprise incident response only if your security team needs evidence. Put it in encrypted offline storage before you delete anything, and keep it. The deletion itself covers your own certificate authority (CA), if you deployed one, along with each other backup. Delete backups of the credentials when no install of the tunnel stack uses the CA.